Notes from the Field is a series of posts in Claude Resources, the part of claude.com where Anthropic collects its articles, guides, webinars and videos. The authors are Anthropic's forward deployed engineers, and the subject is best practices drawn from real customer deployments. Every post takes what those engineers learned while getting Claude into production and recasts it as steps that the reader's own team can follow. The series' "Start here" piece is titled "How Anthropic's engineers turn ideas into AI agents".